Latent time, in the veloVI reference of the scvi-tools skill in Anthropic's bio-research plugin, is pseudotime derived from RNA velocity. The workflow stores it in `adata.obs["veloVI_latent_time"]` once the veloVI model is trained, and displays it on a UMAP with scanpy (imported as `sc`), using the `viridis` colormap.

```python
sc.pl.umap(adata, color="veloVI_latent_time", cmap="viridis")
```